Knowing which accounts, clients or brands are projected to spend more or less than their budget starts with comparing the month's ad spend so far to that budget. In Claude, the Windsor.ai for Paid Media plugin makes this comparison for every connected account, client or brand and points out the projected over-spenders and under-spenders. It does so through the `/pacing` command.